**Worked example: one ticket through Anthropic's classification prompt**

Anthropic's customer support solutions page includes a sample prompt that casts the model as an AI assistant specialized in classifying customer support tickets. It must choose the most appropriate category from a predefined list and explain why. The categories and ticket below are invented for illustration.

The prompt's two template variables, `{{CATEGORY_LIST}}` and `{{TICKET_CONTENT}}`, are placeholders inside XML tags. Filled in, they read:

```
<category_list>
Billing, Cancellations, Technical issues
</category_list>

<ticket_content>
I cancelled last month but was charged again.
</ticket_content>
```

The prompt requires reasoning before the verdict, written inside `classification_analysis` tags in four parts. The model quotes the ticket's most relevant parts, here "cancelled last month" and "charged again." It notes how every category relates to the ticket. It then argues both sides for each one: the new charge favors Billing, for instance, while the earlier cancellation points elsewhere. Finally, it ranks the top 3 most likely categories.

The answer follows in `classification` tags, which hold a `category` tag and a `reasoning` tag with a concise summary. A response in the requested shape could be:

```
<classification>
<category>Billing</category>
<reasoning>The customer's complaint is a charge made after cancelling.</reasoning>
</classification>
```

The same page quotes Ashwin Sreenivas, a CTO and co-founder, on Claude's handling of stepwise instructions. Without naming a model version, Sreenivas said Claude is uniquely skilled at following intricate, multi-step processes with high accuracy, and that it "can navigate the nuanced business logic of each company’s support processes, while catching potential errors before they happen."